# Reading a WIF rule one argument at a time

The Python call below creates a Workload Identity Federation (WIF) rule through the Claude Admin API. It lets GitHub Actions deploys from the main branch act as a service account, which is a non-human identity in the organization.

```python
import anthropic

client = anthropic.Anthropic()

rule = client.organization.federation.rules.create(
    name="gha-deploy",
    issuer_id="fdis_01ABCDEFabcdef0123456789XY",
    match={
        "subject_prefix": "repo:my-org/my-repo:ref:refs/heads/main",
        "claims": {"repository_owner": "my-org"},
    },
    target={
        "type": "service_account",
        "service_account_id": "svac_01ABCDEFabcdef0123456789XY",
    },
    workspace_id="wrkspc_01JwQvzr7rXLA5AGx3HKfFUJ",
    oauth_scope="workspace:developer",
    token_lifetime_seconds=600,
)
```

**`name`** has to match `^[a-z0-9-]+$`, so `GHA_Deploy` is invalid. The length limit is 1 to 255 characters. Uniqueness is per resource type within the organization, and the same naming rules apply to issuers and service accounts.

**`issuer_id`** points at the federation issuer, the registered OIDC identity provider whose JWTs the rule evaluates.

**`match`** holds the conditions a JWT must satisfy. Here they are a subject prefix for the main branch and a `repository_owner` claim.

**`target`** names who the minted token acts as. Binding an issuer to a service account in this way is the purpose of a rule.

**`workspace_id`** enables the rule in that workspace from the moment it is created. A request that leaves it out must send `applies_to_all_workspaces: true` instead; one of the two is required.

**`oauth_scope`** is `workspace:developer`, one of the two scopes an OAuth caller may use, alongside `workspace:inference`.

**`token_lifetime_seconds`** is set to 600.

The client must carry an `org:admin` OAuth token. The returned `rule.id` starts with `fdrl_`.